The compose-outreach skill in the Common Room plugin has Claude write three clearly labeled formats, following `references/outreach-formats-guide.md`. The email has a subject line and a body of 3–5 sentences. The call script has an opening of 1–2 sentences, a value bridge of 2–3 sentences tied to a signal, and a single low-friction ask such as a 15-minute call. The LinkedIn message stays under 300 characters and is warm and personal, with no pitch. Tone is warm and conversational for inbound or community signals and more formal for cold or executive outreach.